Somewhere in a Claude app's codebase, a piece of code receives what the user sent and returns the result that people care about for the feature being tested. It might be a function, an endpoint or a script. Finding it, and getting all parties to agree on it, has to happen before the eval is written, because it defines what counts as "the app" under test. This code is called the flow's entry point.